A parking-garage operator's engineer is restoring self-hosted Claude Managed Agents on Kubernetes and has run this command twice:

```bash
helm upgrade cma-server kubernetes/server/chart --namespace cma-server -f cma-server-values.yaml --wait
```

Both runs failed, although the servers are ready. Before trying a longer wait, she should check the dispatcher's environment key. The dispatcher is the component that manages sandboxes, and environment keys are the credentials that workers authenticate with. The dispatcher's key might be newer than the backup. A restore puts environment keys back as they were when the backup was taken, and any key created afterward is gone from the database.

A failed server-chart upgrade combined with ready servers is the symptom that points to this check, especially if the engineer recalls that the dispatcher's key was created after the backup.